**Q: Claude just made me a slide deck and I'd love for it to land in my cloud storage without me downloading and uploading it by hand. Is that a thing, or am I dreaming?**

That is a real feature, called file transfers with connectors. You can ask Claude to send a file to a connected app, and putting a deck Claude made into your cloud storage is the example given in Claude's changelog. The reverse also works: when a connected app offers a file, you can ask Claude to save it. Your cloud storage has to be connected through a directory connector whose developer has added file support. Claude will ask you before it sends the first file to that app.